**Q: I coordinate an alignment research program with lots of researchers and outside collaborators. Should I tell each of them to apply separately for Anthropic's free API credits?**

Anthropic recommends applying as a group. For its External Researcher Access Program, a research program with multiple researchers and collaborators should set up a single account that represents the entire program, then submit an application at https://forms.gle/pZYC8f6qYqSKvRWn9. If the application is approved, Anthropic allocates the credits to a single Claude Console organization ID, the identifier of your group's organization in Claude Console. From there you can distribute the credits flexibly among your researchers.